**Q: What's the lookup order for Git Bash on Windows if I configure nothing?**

With `CLAUDE_CODE_GIT_BASH_PATH` unset, Claude Code searches for `bash.exe` in two steps:

1. It checks the default install locations, `C:\Program Files\Git` and `C:\Program Files (x86)\Git`.
2. It then turns to the `git` on your `PATH` and uses `bin\bash.exe` from that Git installation.

The second step has an exception. Claude Code skips a `git` located in the folder you launched from, or below that folder in a path containing `node_modules` or a virtual-environment folder like `.venv` or `env`. To choose an installation yourself, set `CLAUDE_CODE_GIT_BASH_PATH` to its `bin\bash.exe`.